Each quarter, a restaurant holding company's analyst emails every brand for its Claude numbers and pastes the replies into one spreadsheet. The brands are child organizations under a single parent organization, and a developer has been asked to replace the email round with one job.

The Usage and Cost Analytics API (beta) can report across the child organizations of a parent organization. What makes that possible is the level at which the key was created: the job needs a key with the `read:analytics` scope that was created at the parent organization level.

With that parent-level key, the job calls `GET /v1/organizations/analytics/usage` for token and request counts and `GET /v1/organizations/analytics/cost` for USD cost. Direct HTTP calls need the `anthropic-beta: analytics-usage-cost-2026-08-24` header and an `anthropic-version` header, which the SDK and the `ant` CLI send automatically.